A backend developer for an electronics seller wants to hide the tools a given shopper cannot use, sending a shorter list on some requests. A colleague warns that this may hurt caching.

Anthropic's commerce-agents repository does the opposite of hiding. Every registered tool ships on every request, and the executor decides on arrival whether a call can be served. The commerce-prompt-caching skill counts deciding `tools[]` membership per request as something that breaks a cache hit.

Order is fixed too. `build_tools` in each role's `tools/registry.py` emits the built-in tools in a fixed order, with the `load_skill` enum sorted; the merchant builder adds `run_analysis` after them when enabled. Extensions follow in the order given, then `web_search` when enabled. The developer should keep the list constant and refuse unavailable calls in the executor.